A credit analyst opens a sponsor's buyout workbook and gets a warning that some formulas depend on their own results. She can't tell whether this is a design choice or a mistake.

It may be deliberate. According to the audit-xls skill, in the earnings-reviewer plugin of Anthropic's anthropics/financial-services repository, the loop interest → debt balance → cash → interest is a common intentional circular reference in LBO (leveraged buyout) and 3-statement models. A circular reference is a chain of formulas that leads back to its own starting point.

At model scope, the whole-workbook audit, the skill gives Claude different instructions for the two cases. If the circularity is intentional, Claude is to verify that an iteration toggle exists and works. If it is unintentional, Claude is to trace the loop and flag how to break it. The skill also says to report first and change nothing without asking.